**Q: I understood that the catalyst-calendar skill's weekly preview ties events back to positions instead of only listing dates. True?**

True. The weekly preview from the catalyst-calendar skill, in the equity-research plugin of anthropics/financial-services, ends with a part headed "Position Implications". It covers three things: events that could move specific positions, any pre-positioning recommended, and risk management ahead of binary events. One caveat from the repository's README applies. It states that nothing in the repository constitutes investment advice, that the agents do not make investment recommendations or execute transactions, and that every output is staged for human sign-off. The position implications are therefore draft analyst work for a qualified professional to review.